**`deleteSubTransactionRollupRules` (TRES Finance mutation)**

`deleteSubTransactionRollupRules` is the GraphQL mutation that deletes TRES Finance rollup rules, the rules that aggregate repetitive sub-transactions. It takes a list of integer rule IDs and returns the IDs it deleted along with any failures.

```graphql
mutation DeleteRollupRules($ruleIds: [Int]!) {
  deleteSubTransactionRollupRules(ruleIds: $ruleIds) {
    results { deletedIds failures { ruleId reason } }
  }
}
```

A failure typically means the rule is already active. The tres-rollup-rules skill for Claude Code tells Claude to list the rules first, confirm the rule IDs with the user before deleting, and afterwards report both `deletedIds` and `failures` with their reasons.